**`LegalSummaryIndexedDocuments`**

`LegalSummaryIndexedDocuments` is the Python class that implements Summary Indexed Documents, a Retrieval-Augmented Generation method that ranks document summaries against a query, in the Claude Cookbook guide "Summarization with Claude" (August 7, 2024). Its constructor takes a Claude client and sets up `self.documents`, a list of dicts, and `self.summaries`, a list of strings. The `add_document` method adds a document to the index.

```python
class LegalSummaryIndexedDocuments:
    def __init__(self, client):
        self.client = client  # Claude client
        self.documents: list[dict[str, str]] = []  # List of docs to store
        self.summaries: list[str] = []

    def add_document(self, doc_id: str, content: str):
        self.documents.append({"id": doc_id, "content": content})
```